**`install_lacks_bedrock`, `preinstalled` and `credential_stays_here`**

These three words can end Claude Desktop's `main.log` line `[SSH] Whether conversations on <host> may be resumed here:` for a Linux or macOS SSH host (the line is worded differently before version 18.19841.0). `install_lacks_bedrock` means the device isn't set up to send requests straight to Amazon Bedrock. `preinstalled` means the device has `sshHostProgramsPreinstalled` on. `credential_stays_here` means the credential kind doesn't work on a remote host and the host's managed settings name no launcher.